**`capability_expansion` finding**

`capability_expansion` is a finding from the NVIDIA OpenShell prover, the gateway's check on proposed policy changes. It means a proposal adds a new HTTP method on a (binary, host, port) that already had credentialed reach. According to the OpenShell v0.1.2 policy advisor guide, mutating methods (PUT, POST, PATCH, DELETE) are typical sources of it. The reviewer sees exactly which method was added and decides whether it is part of the agent's task.